When a contractor leaves a mobile parking-payment company, a script lists the organization's API keys and groups them by workspace so an engineer can review them. On the latest SDK, the grouping step finds nothing to group by.

Claude Platform's Admin API changed this in API version `2026-10-21`, which newer SDK and `ant` CLI releases send by default. The API key list, retrieve and update responses no longer include `workspace_id`, and no error says so. They return `scope` instead. For a key in one workspace, `scope.workspace_id` is that workspace's real ID, the Default Workspace included. A key for all workspaces has no `workspace_id` and looks like this:

```json
"scope": {"type": "organization"}
```

The script should handle that case separately. The `workspace_id` filter on the API key list is unchanged, so filtered requests need no edits.